An esports tournament organizer uses Claude to write bracket commentary. Its monitoring gateway ingests traces on a path of its own, `/custom/traces`, and the developer is about to build a small rewrite proxy so that Claude's trace deliveries land there.

The proxy isn't needed. By default the Claude API sends spans to an OpenTelemetry destination's **OTLP endpoint URL** plus `/v1/traces`, but an optional field covers platforms that receive traces elsewhere. In the Claude Console's destination form, he goes to the **Traces** section, opens **Advanced**, and enters the full address as the **Traces endpoint URL**:

```
https://gateway.example.com/custom/traces
```

The API then uses this URL. Its host has to match the host of the **OTLP endpoint URL**, so that field must also point at `gateway.example.com`.